**`SCHEME_PREFIX`: a shared test for missing schemes**

`SCHEME_PREFIX` is the regular expression that the example URL policy for the beta browser toolset uses to detect a scheme. Supported models such as `claude-opus-5-6` can leave the scheme out and send `example.com`, so the example adds `https://` before it reads the host. The Python SDK passes your driver's `navigate` the URL as Claude wrote it, without that addition. Apply the identical test there, so the browser opens the URL that the policy checked. The TypeScript SDK works the same way.

```python
import re

SCHEME_PREFIX = re.compile(r"[a-z][a-z0-9+.-]*:", re.IGNORECASE)
with_scheme = url if SCHEME_PREFIX.match(url) else f"https://{url}"
```